Names in the Claude API's MCP connector (beta), such as the `name` given to a remote server in `mcp_servers`, should be short. They should contain only ASCII letters, digits, hyphens and underscores; `example-mcp` is a name that fits. On Claude Opus 5.6 and Claude Sonnet 5.6, a name outside these guidelines can make the request return a 400.